Two weeks of safety-review history seemed plenty to a developer at a bike-sharing company, so she entered a short value on both of the company's self-hosted Claude Managed Agents servers:

```yaml
risk_detection:
  retention_age: 336h
```

One server came up normally. The other would not start.

The difference was `risk_detection.serve`, the setting that says whether the server offers risk detection. On the first server it was unset. In that case, when the server offers risk detection, any `retention_age` below `672h` is swapped for `672h`, and old reviews and past checks are still deleted at that age. The second server's file had `serve: true` written in it, and with that explicit value a `retention_age` under `672h` blocks startup.

Raising the value to `672h` or more and applying the change suits both servers. Deleted reviews cannot be recovered.